Eight of forty-five sample menus went through a trial run of a wine-pairing assistant built on Claude, and the scores looked good. Its developer would like to treat that result as the starting score and generate the report straight away.

In the `/claude-api build-eval` workflow, that trial is the pilot, an early run of the eval. The HTML report comes after a baseline run, which covers the full input set on the model the user cares about. A pilot can stand in as the baseline only when it already covered every case. Eight menus out of forty-five doesn't meet that condition, so all forty-five have to run on the target model first, and the report is built from those results. Had the pilot included all forty-five menus on that model, its results could be reused without a second run.